**Q: I run Claude's tool calls at the same time. If one blows up, I just let the exception propagate and treat the turn as failed. Is that reasonable?**

It throws away work that succeeded. When three tool calls from one Messages API response run at once, one can fail while the other two finish normally. If your code raises an exception and nothing catches it, the tool-use loop stops, and the two good results are lost with it.

Catch the exception and send the failure back to Claude as a result. That result is an ordinary `tool_result` block with the error message as its content and `is_error: true`. It goes in the same user message as the successful results, so one bad call doesn't stop the loop.